**Decision guide: can you use Bypass permissions here?**

Bypass permissions (`bypassPermissions`) is the Claude Code permission mode that runs everything without asking, with a few exceptions. It is meant for isolated containers and VMs only. Whether you can select it depends on where the session runs and which interface you use.

**Are you in the VS Code extension?** Turn on **Allow dangerously skip permissions** in the extension settings. Until you do, the mode is left out of the mode indicator, and a `bypassPermissions` value in `claudeCode.initialPermissionMode` or `permissions.defaultMode` starts the conversation in Manual, where Claude asks before most edits and commands. Auto has the same fallback to Manual when auto mode isn't available.

**Are you in the Code tab of the Claude desktop app?** The answer turns on your plan. Pro, Max, and Ultra users enable **Allow bypass permissions mode** in Desktop settings. On Team and Enterprise plans, organization policy decides instead.

**Is it a cloud session?** Bypass permissions isn't offered. The choices are Accept edits, Plan, and Auto. Auto, in which a classifier model reviews actions in your place, appears unless your organization turns it off. On claude.ai/code it is grayed out when the selected model doesn't support it.

**Is it a Remote Control session**, running on your local machine and used from the web or mobile app? Bypass permissions can't be selected from the app. For a session you started yourself, the app offers Manual, Accept edits, Plan, and Auto, and Auto works only if the session meets the auto mode availability requirements.